CMEK, or customer-managed encryption keys, does not behave identically across Claude products. The feature has Anthropic encrypt certain data at rest with a key from the customer's own cloud, and the product in use sets three things: what that key encrypts, what stays under Anthropic's key, and which features turn off or change. Claude Platform and Claude Enterprise each have a separate coverage page for looking up a feature.